**Is there a Claude Code plugin that checks for security holes while Claude is writing the code, rather than afterwards?**

Yes. Semgrep is a plugin for Claude Code, listed in the plugin marketplace on claude.com, that does this. Its listing says it "catches security vulnerabilities in real-time and guides Claude to write secure code from the start." That covers two jobs. One is detection: vulnerabilities are flagged while Claude is producing code, through scans that run after each edit. The other is guidance: the plugin supplies Claude with secure coding defaults so the code is meant to be secure from the beginning instead of being repaired later.